`wrong version number` is the expected error when curl is pointed at the proxy of an MCP tunnel on Claude Platform (research preview) over HTTPS:

```bash
curl https://<proxy>:8080
```

The proxy's listener is plaintext WebSocket, and TLS occurs inside the WebSocket stream. To verify the tunnel, go through a Managed Agent or the Messages API.